`/litigation-legal:oc-status`, which drafts status-request emails to outside counsel in Anthropic's litigation-legal plugin, can be run ad hoc at any time, apart from its weekly schedule. It has two on-demand forms:

```
/litigation-legal:oc-status
/litigation-legal:oc-status --slug=[slug]
```

The first form applies the default filter. The second limits the run to one matter, identified by the slug that replaces `[slug]`.